After an API error ends the conversation, worker threads in a ticketing platform's Python agent keep going with jobs that nobody will read. A loop for async tools on the Claude Messages API is responsible for ending the calls that it stops, so its background work needs a stop signal. Anthropic's Python example shares one `threading.Event` among the workers. Its slow tool is a stand-in that spends 10 seconds waiting on that event:

```python
import threading

stop = threading.Event()


def run_tests(package: str) -> str:
    if stop.wait(timeout=10):
        raise RuntimeError("The test run was stopped.")
    return f"{package}: 227 passed, 1 failed (test_login)"
```

If the event is set, `stop.wait(timeout=10)` returns true and the function raises `RuntimeError`. Otherwise the 10 seconds pass and the fixed summary comes back.